A Claude Code hook can be narrowed to certain kinds of notification by putting the type in its matcher. Prompt types are `permission_prompt` and `idle_prompt`; auth types are `auth_success` and `auth_storage_failure`; agent types are `agent_needs_input` and `agent_completed`. Elicitation types are `elicitation_dialog`, `elicitation_url_dialog`, `elicitation_complete`, and `elicitation_response`. Quota types are `quota_auto_resume_fired`, `quota_auto_resume_stale`, and `quota_auto_resume_disabled`, and there is also `plugin_notification`. The event that accepts these values is `Notification`.

```json
{
  "hooks": {
    "Notification": [
      {
        "matcher": "agent_needs_input|agent_completed",
        "hooks": [
          { "type": "command", "command": "/path/to/notify.sh" }
        ]
      }
    ]
  }
}
```